A product catalog embedded in a Claude system prompt hasn't been edited, yet requests keep missing the prompt cache. The content may be equal while the rendered bytes are not. In Python, look at how the catalog becomes a string. Building it by looping over a `set` can yield different prefix bytes, and so can calling `json.dumps(d)` with `sort_keys=True` left off. Since the Claude API caches on an exact prefix match, both count as non-deterministic serialization.